**What exactly is a "local session transcript" in the Compliance API?**

It is a transcript of a session that ran on a user's own machine, in an app such as Cowork or Claude Code. Anthropic's Compliance API stores these transcripts for 6 years by default. An organization that sets a finite custom conversation retention period in claude.ai gets that period instead. Not every local session produces one: the Compliance API does not capture local sessions for which zero data retention (ZDR) is in effect. A different rule also applies with HIPAA readiness enabled, where only Cowork and Claude Code local sessions are captured and their transcripts are stored for 30 days.